# How to update plugin code for Anthropic Go SDK 2.22.0

Version 2.22.0 (2026-12-14) of the Anthropic Go SDK added plugins and plugin marketplaces outside beta. Go programs written against the beta plugins methods need the following review when they upgrade.

1. **Drop assumptions about the beta header.** The beta plugins methods stopped sending `ce-plugins-2026-09-01`, which the API no longer needs.

2. **Rename the installation-setting write.** The beta method that writes a plugin's installation setting changed from set to update, the name it has outside beta.

3. **Fix error type references.** For beta callers, the error and details types for six codes lost their Beta prefix and moved out of the beta namespace: `plugin_name_taken`, `registration_pending`, `scan_failed`, `scan_pending`, `skill_name_taken` and `unsupported_charset`.

4. **Remove handling of `organization_member`.** An installation setting's target no longer has that variant.

5. **Search for old scan reasons.** The field `content_scan.reason` became an enum, a fixed set of named values, and its values switched from kebab-case (hyphens) to snake_case (underscores):

```
before 2.22.0: credential-exposure
from 2.22.0:   credential_exposure
```

   Give this step particular care. Code that compares the old strings stops matching and reports no error, so search the codebase for hyphenated reason values.

6. **Check shared types and spellings.** Plugin types that had been nested under each use became shared named types. Names for the gitlab marketplace source and the cli component type took on each language's spelling of GitLab and CLI, and `commit_sha` and `last_sync_read_sha` on plugin marketplaces followed each language's spelling of SHA.